# Questions and answers: strict permission settings in Claude Code

**Can one rule shut off a whole group of tools?**
Yes. In `permissions.deny`, the array of rules for tool uses that Claude Code blocks, tool names accept glob patterns. Use `"mcp__*"` to deny all MCP tools and `"*"` to deny all tools.

**Does a deny rule work on `EndConversation`?**
Not while Claude has something else to use. As long as any other tool is still available to Claude, a deny rule for the `EndConversation` tool is ignored.

**What does `permissions.blockReadsOutsideWorkingDirectories` do to my personal setup in `~/.claude/`?**
This setting, which needs Claude Code v2.1.257 or later, makes Claude's file tools refuse reads outside the working directories. It makes an exception for files that Claude Code itself depends on. Your skills, plugins, rules, agents and commands stay readable, and so does the `CLAUDE.md` memory file under `~/.claude/`.

**With that block on, must I answer every prompt for shell commands myself?**
Under certain conditions, no. If the session is in auto mode or plan mode and connects directly to the Anthropic API, the auto mode classifier can review shell commands that would otherwise have prompted you.

**How do I turn the block off again?**
It takes two steps. First, find every settings file that sets `blockReadsOutsideWorkingDirectories` and remove the key from each one, because a `true` left in any file keeps the block in force. Second, restart each Claude Code session that is running.